**Why every agent in a run may share one model**

If a session's agent runs on `claude-opus-5-6` and lists no agents for its workflows, the workflow defines all of a run's agents inline, and each inherits `claude-opus-5-6`. In Claude Managed Agents (beta; `multiagent_20261001` isn't on Amazon Bedrock), you bring in another model by creating an agent on it and adding that agent to `workflows.predefined_agents`. A run can then draw on listed agents, inline ones, or both. In Python:

```python
researcher = client.beta.agents.create(
    name="researcher",
    model="claude-haiku-5-5",
    tools=[{"type": "agent_toolset_20260401"}],
)

lead = client.beta.agents.create(
    name="lead",
    model="claude-opus-5-6",
    tools=[{"type": "agent_toolset_20260401"}],
    multiagent={
        "type": "multiagent_20261001",
        "workflows": {
            "type": "enabled",
            "predefined_agents": [{"type": "agent", "id": researcher.id}],
        },
    },
)
```